**Recording what an RFQ actually says: the customer-inquiry-intake skill**

A request for quotation (RFQ) is a customer asking a manufacturer what a job would cost and when it could be delivered. The customer-inquiry-intake skill in the Claude for Manufacturing plugin extracts such requests into one consistent intake form, and several of its rules separate reading a document from guessing at it.

Tolerances show the distinction most clearly. When a drawing arrives as an image with no dimensions in text, the skill tells Claude to extract what is visible and mark that line for human review. The rule is absolute: never infer a tolerance from a drawing. A feature that has no callout of its own but falls under a general tolerance note is a different case. There the skill applies the note, records `reading_basis: general_note` and cites the note, because applying a written note counts as reading.

Gaps are recorded as gaps. The skill keeps a missing register for things that were never stated. A drawing with no revision goes on it, and so does a change the customer says is coming. Each of the two is also raised as a question to the customer.

The customer's structure is preserved. A quantity given as a range or with price breaks is captured in that shape and never averaged. An RFQ covering multiple parts with different dates becomes one inquiry with multiple line items, each carrying its own date.

Commercial terms get the same attention. Where a customer's terms conflict with the plant's standard terms, the skill tells Claude to flag the conflict and not to accept it silently.